**What type value do I use when marking a customer who qualifies under our own Anthropic-approved ZDR criteria?**

Set the type to `policy`. That value is for end customers (your platform's customers) who meet eligibility criteria for zero data retention (ZDR) that Anthropic approved in writing. Apply the criteria to each end customer, and record three things: the criteria, the date and the result. A customer who doesn't meet them isn't ruled out yet, so check those remaining customers against Anthropic's eligibility list too. Under either route, the customer must have a direct agreement with you, and each one you mark needs a user profile. Don't start serving anyone else with ZDR.